The error families of `POST /v1/oauth/token`, the token exchange endpoint for Workload Identity Federation on Claude Platform, are two, and both use the standard API error shape. `400 invalid_request_error` carries a message that names the problem directly. Such requests are rejected before the rule's organization is confirmed, so they leave no entry in the Claude Console's authentication history. `401 authentication_error` covers assertion denials, meaning a refused JWT, and its message is the opaque `Authentication failed`.